Kwame tries to switch off activity capture in his retail company's Claude organization, and the call comes back with a 400. His JSON is valid, so he retries three times and gets the same refusal.

The refusal comes from a dependency, not a typo. On the Claude API's beta endpoint `POST /v1/organizations/compliance_settings`, a request with `state` set to `disabled` that would turn the Compliance API off can be refused if the organization has a feature that requires the Compliance API. The response has HTTP status 400, and `error.details.error_code` in its body holds this value:

```
compliance_api_in_use
```

The error message says which feature needs the Compliance API. Kwame changes his script to print that message, which tells him what stands in the way of the change he requested.